Speed is not the main measure of success when an educator creates slides, guides and quizzes with AI. The larger gain is a set of materials that hold together, match the objectives, and carry the teacher's own pedagogical vision. Time savings do come with the approach, yet efficiency alone is not the aim. That emphasis on coherence and quality closes the Lesson 4 video in Claude Academy's AI Fluency for Educators course.